**What the Zeeg plugin lets Claude do**

*Question: We run our appointments through Zeeg. Is there any way to handle that from inside Claude?*

Yes. Zeeg is listed as a plugin in the Claude marketplace, and it lets you work with three parts of your Zeeg account from Claude: scheduling, the CRM, and the AI phone agents. On the scheduling side, you can book meetings and move them. In the CRM, which holds your records of people and companies, the plugin helps keep those records clean. For the phone agents, which are voice agents that make calls, you can review how they perform and tune them. The plugin does this work by connecting to the Zeeg MCP server.